When the build breaks, an embedded firmware developer wants his Claude Code shortcut to recognize the failure and help him work out why, instead of only dumping the output.

The error handling pattern in the plugin-dev plugin's command-development skill runs the script with a fallback marker inside a slash command:

```markdown
---
description: Build with error handling
allowed-tools: Bash(*)
---

Execute build: !`bash ${CLAUDE_PLUGIN_ROOT}/scripts/build.sh 2>&1 || echo "BUILD_FAILED"`

If build succeeded:
Report success and output location
If build failed:
Analyze error output
Suggest likely causes
Provide troubleshooting steps
```

The inline bash line runs the plugin's `build.sh`, found through `${CLAUDE_PLUGIN_ROOT}`, the variable holding the plugin's absolute path. `2>&1` merges error output into the result, and `BUILD_FAILED` is printed if the script fails. On success the example command reports success and the output location. On failure it analyzes the error output, suggests likely causes and provides troubleshooting steps.